`/build-dashboard` is a skill in the Data Analyst plugin, named `data`, which Anthropic publishes in its GitHub repository anthropics/knowledge-work-plugins. It is invoked with a description of the dashboard and, optionally, a data source:

```
/build-dashboard <description of dashboard> [data source]
```

The skill builds a self-contained interactive HTML dashboard containing charts, filters, tables and professional styling. The resulting file opens directly in a browser, and no server is required to view it.